Passing a secret to a resource in the beta Anthropic Terraform provider involves three pieces. A variable declared with `ephemeral = true` supplies the value. A write-only argument, recognizable by its `_wo` suffix and requiring at least Terraform 1.11, receives it. A companion version argument is set alongside. To deliver a replacement secret later, change that companion, whose name ends in `_wo_version`.